**How do I push a batch of user lookups through `ZoomRateLimitedQueue`?**

`ZoomRateLimitedQueue` is the request queue class from the rate-limiting guide of the partner-built Zoom plugin in Anthropic's knowledge-work-plugins repository. Create one instance, wrap each Zoom API call in a function, and hand that function to `queue.add`. Since `add` returns a promise, `Promise.all` can collect every result:

```javascript
// Usage — process 10 requests/sec max
const queue = new ZoomRateLimitedQueue(10, 100);

const userIds = ['user1', 'user2', 'user3', /* ... */];
const results = await Promise.all(
  userIds.map(id =>
    queue.add(() => zoom.request('GET', `/users/${id}`))
  )
);
```

The guide describes the `(10, 100)` settings as processing at most 10 requests per second. Pass the arrow function and not the call itself, so the queue decides when each request starts.